The `actor.email_address` field is a point-in-time value: in the Compliance API Activity Feed it gives the address that the person had when the activity was recorded. For that reason, an allowlist of Security posture attestation managers in a security information and event management (SIEM) system should hold `user_id` values and match on `actor.user_id`. Anthropic's sample rule calls the list `allowed_user_ids`:

```sql
AND NOT (actor.type == "user_actor" AND actor.user_id IN allowed_user_ids)
```